An energy-monitoring firm finds an unknown login on the server that runs its tunnel stack under Docker Compose. That server links meter-reading MCP servers to Claude through a research preview MCP tunnel in Claude Enterprise, and the tunnel's page says "Use connect tokens for this tunnel." The engineer proposes swapping one token and writing a personal checklist for inspecting the other tunnels.

A possibly exposed host needs more than a token swap. When the page carries that banner or shows a **Beta token**, and a cluster, host, or Owner's account could be exposed, work in this order:

1. An Owner revokes each active Tunnels API key on the **Tunnels** page, using **Manage keys** under **Tunnels API**.
2. The team follows the compromised MCP tunnel response, "Respond to a compromised MCP tunnel."

That response includes the check of each tunnel, so it covers the inspection the engineer planned to improvise.